A school timetable builder asks Claude Opus 5.6 to fit teachers, rooms and classes together. Its client drops the connection whenever no visible words have arrived for a while, so the hardest schedules fail before any answer appears.

A stretch without visible words is expected here. On Claude Opus 5.6 and Claude Sonnet 5.6, thinking summaries don't stream while the model thinks. If a thinking block gets a summary, it is delivered after that block's thinking ends, and a block may get none.

In the meantime, the client should treat `thinking_delta` events with an empty `thinking` string as progress. These are `content_block_delta` events in the Claude Messages API stream:

```json
{"type": "content_block_delta", "index": 0, "delta": {"type": "thinking_delta", "thinking": ""}}
```

Restarting the client's idle clock on each of these, instead of discarding them as blank, keeps the request from timing out.